**Which operations do I have to implement for Claude's text editor tool?**

Four commands: `view`, `str_replace`, `create` and `insert`. The text editor tool, named `str_replace_based_edit_tool` in Claude API requests, leaves their execution to your application, so your handler needs a branch for each. `view` reads a file or lists a directory, `str_replace` swaps existing text for new text, `create` makes a file, and `insert` adds text at a given line number. Claude names the operation in the `command` field of the `tool_use` block's `input`:

```json
{
  "type": "tool_use",
  "id": "toolu_01A09q90qw90lq917835lq9",
  "name": "str_replace_based_edit_tool",
  "input": {
    "command": "view",
    "path": "primes.py"
  }
}
```